**Why a gateway config change on AWS needs a new image tag**

Changing `gateway.yaml` in the Claude apps gateway AWS example bundle (`examples/gateway/aws`) calls for a rebuild with a fresh tag, which `setup.sh` derives from a hash of that file. The reason is that the configuration is baked into the image, next to the AWS RDS certificate bundle and the prebuilt `linux-x64` binary. Baking it in exposes no secret values: credentials appear only as `${VAR}` references that resolve when the gateway boots. The file that assembles these pieces is the bundle's `Dockerfile`.